**A clean second attempt at a Claude turn**

To have Claude produce a stalled turn from the beginning, build a request that holds neither a resumption token nor any of the blocks from that turn, and send it. Whatever the turn had already shown to the user has to be cleared from the display as well. Among the no-token choices in Resumable Messages (beta on Claude Platform), this one is named Start again.